**Fields and defaults of `BetaComputerToolset20260801`**

`BetaComputerToolset20260801`, the computer toolset in the Claude beta Messages API, is one `tools[]` entry declaring the computer tool family. Every member of the family is enabled by default, zoom included. The entry carries only `type`, `configs` and `cache_control`. The single-tool options `display_number` and `enable_zoom` are not fields of a toolset entry, and zoom is controlled via `configs.zoom.enabled`, as in this fragment:

```json
"configs": {"zoom": {"enabled": false}}
```